**lua-lsp for Claude Code on Linux: install commands per distro?**

The README for lua-lsp, the Claude Code plugin for the Lua language server in anthropics/claude-plugins-official, gives three package-manager commands:

```bash
# Ubuntu/Debian (via snap)
sudo snap install lua-language-server --classic

# Arch Linux
sudo pacman -S lua-language-server

# Fedora
sudo dnf install lua-language-server
```

All three install a package called `lua-language-server` and run with `sudo`. Ubuntu and Debian use snap, with the `--classic` flag. Arch Linux uses `pacman -S`, and Fedora uses `dnf install`.